**The `browser` toolset: ZDR yes, HIPAA no**

The browser use tool, added to `/v1/messages` as the `browser` toolset, is client-side. Anthropic does not run the browser actions or retain page content beyond standard API handling, which makes the tool eligible in the Claude Messages API for zero data retention (Legacy ZDR and Enterprise Frontier Safeguards ZDR, in beta). HIPAA readiness does not cover it. Requests that include the tool are not blocked, so a HIPAA-enabled organization must itself keep protected health information out of it.